Grader blind spots are the correct outputs that a grader, the scoring function of an eval, wrongly rejects. In a Claude Platform eval that compares variants (different models, prompts or configurations), a grader that does this often distorts the result. The scores then partly show which variant happens to match the grader's blind spots, not which one is better. Reading a handful of outputs marked wrong before a full pass reveals the problem.